The Build Once AI Pages plugin in the Claude marketplace includes two components. The first is a connector named Buildonce, which connects to mcp.buildonce.ai. The second is a skill named publish-and-host, which publishes and hosts a web page made in the conversation. Both appear under the "What’s included" heading of the plugin's listing.